Support staff at a mobile-game studio open the list of assistant runs and see only IDs. The developer keeps a side spreadsheet that maps each run to a ticket number and wonders what else a run can be given at launch.

In Claude Managed Agents (beta, header `managed-agents-2026-04-01`), the CreateSession body requires `agent` and `environment_id` and can also carry `async_tools`, `title`, `resources`, `vault_ids`, `budget`, `metadata` and `initial_events`. A `title` and `metadata` replace the spreadsheet, and `initial_events` sends the first message and starts the agent loop in the same call.

```json
{
  "agent": "agent_abc123",
  "environment_id": "env_abc123",
  "async_tools": { "type": "enabled" },
  "title": "Login bug report",
  "metadata": { "ticket": "4821" },
  "initial_events": [
    { "type": "user.message", "content": [{ "type": "text", "text": "Review the auth module." }] }
  ]
}
```

`initial_events` holds at most 50 events and accepts only `user.message` and `user.define_outcome`. Validation is all-or-nothing.